What has to go into the request so that Claude Sonnet 5.6 can open a university's course catalog, read it, and type into its search box? The TypeScript developer of a timetable builder expects a tool name, a schema for each action and an opt-in header.

None of those is needed for the browser use tool on the Claude API, which lets Claude drive a browser that the application runs. It is one `tools` entry with no `name`, sent with no beta header:

```json
{"tools": [{"type": "browser_toolset_20260801"}]}
```

This entry is a toolset, a group of member tools that Claude calls individually. Among them are `navigate`, `read_page`, `left_click`, `type` and `screenshot`, which cover the catalog task. Four members are off by default: `javascript_exec`, `file_upload`, `read_console` and `read_network`. The tool isn't available in Managed Agents.